**How to bring an existing OpenTelemetry destination under Terraform**

An OpenTelemetry destination is an OTLP/HTTP endpoint that receives exported spans from an Anthropic organization's workspaces. One that already exists can be imported into the `anthropic_beta_telemetry_destination` resource of the Anthropic Terraform provider, which is beta pre-release software.

**1. Write the resource block.** The required arguments are `endpoint_url` and `workspaces`. The values here are examples, and `example_beta_telemetry_destination` is a sample resource name.

```terraform
resource "anthropic_beta_telemetry_destination" "example_beta_telemetry_destination" {
  endpoint_url = "https://gateway.example.com"
  workspaces   = { all = {} }
}
```

**2. Run the import.** The `terraform import` command takes the resource address and the destination ID. Destination IDs have the form `tdst_...`, and the real one replaces the placeholder below.

```shell
terraform import anthropic_beta_telemetry_destination.example_beta_telemetry_destination '<destination_id>'
```

**3. Check whether the destination is receiving deliveries.** The answer is in the resource's `state` attribute, whose nested attributes are `enabled` and `disabled`. All three are read-only, so they are values to inspect and do not belong in the resource block.

**4. If it is disabled, read the reason.** The read-only `state.disabled.reason` attribute distinguishes a destination that a caller disabled from one that the API disabled, and in the second case it gives the cause.

Terraform does not change `state`, so editing the configuration is not the way to switch a destination back on after the API disables it. The Console or the API does that job.